**Projects that send Messages API requests for a customer holding their own bucket**

The request-sending Google Cloud projects for an Enterprise Frontier Safeguards (EFS, beta) end customer with their own key and bucket are set up by the Anthropic account team at the platform's request. The project where the platform saved its own bucket is off limits for this traffic. A sending project must have no EFS bucket set, and no other organization can be using it for EFS. Breaking either rule can cause requests to fail or keep the customer's data from ever reaching their bucket.